**Q: I've set up a Claude project for my web app and want the repo in there as background material. I looked for "Add from GitHub" like in chats but can't find it. Where is it?**

In a Claude project, the option has a different label and location. Click the "+" button in the upper right corner of the project knowledge section and select "GitHub" from the drop-down. Next, either search through the repositories that you have access to or paste a repository URL. A file browser then lets you select specific files and folders.

Whatever you select is added to the project knowledge, where Claude can access and process it. If you aren't yet authenticated with GitHub, you'll first be redirected there to authenticate.